# How to reach a Claude Code session from a different directory

The Claude Code CLI keeps saved conversations, called sessions, by project directory. These steps find one when you aren't standing where it started.

1. **Try the most recent session here.** `claude --continue` reopens the latest session in the current directory. From Claude Code v2.1.257, that can be a background session that has finished. It won't open one that is still running: if you moved your latest conversation to the background and it is still working, Claude Code exits with `Your most recent conversation is running in the background` and the session's ID. Attach to it from `claude agents`, or go on to the next step and pick another session.

2. **Open the session picker** with `claude --resume`.

3. **Widen the list.** `Ctrl+W` covers all worktrees of the repository. `Ctrl+A` covers every project on this machine.

4. **Select the session.** What follows depends on where it came from:
   - Another worktree of the same repository: Claude Code resumes it in place. If that worktree no longer exists, it resumes in your current directory.
   - An unrelated project: Claude Code puts a `cd` and resume command on your clipboard in place of resuming, so paste and run that command. If the project's directory no longer exists, the `cd` would fail, so the session resumes in your current directory.

5. **Move a session that belongs somewhere else.** Running `/cd` in the session relocates it to the new directory's project storage. After the move, it is listed in that directory's picker.